**The login reminder disappeared, but the tool is still signed out**

On Monday, Claude Code told Farid, a computer science student, that one of his connected tools needed a login. He was rushing and ignored it. On Tuesday the message didn't return, and he assumed the problem had resolved itself.

It hadn't. The message was Claude Code's startup notice for MCP servers that need authentication, where an MCP server is an external tool connected over the Model Context Protocol. The notice announces each server a single time. At later launches it leaves that server out of the count until the server has connected and then needs sign-in again.

To see the real state, Farid runs this at the Claude Code prompt:

```text
/mcp
```

That list still shows every server that needs sign-in, including ones the notice has already announced, and he can complete the OAuth flow from it.